When a GmbH or UG needs to bill a customer, issue a credit note, see which invoices are still open, or create a Mahnung (dunning notice), Claude can handle these steps with the user's approval for each change. Two tools named for this work are `create_rechnung` and `create_mahnung`, and they belong to the Legistry connector listed in the Claude marketplace.